# Prefill in the Claude Messages API

Prefill means making the final entry in `messages` an `assistant` message. The response content then continues immediately from that message's content, which constrains part of the model's response. Support depends on the model: on models that don't support prefill, a request that ends with a partial `assistant` response returns a 400 error. This example is for models that do support it:

```json
[
  {"role": "user", "content": "What's the Greek name for Sun? (A) Sol (B) Helios (C) Sun"},
  {"role": "assistant", "content": "The best answer is ("}
]
```